**Compliance credentials behind Anthropic's commercial products**

Anthropic maintains a set of four compliance credentials for its commercial products, a group that includes Claude for Work and the Anthropic API. They are part of Anthropic's stated commitment to the safety and security of its users' information.

The first item is a HIPAA-ready configuration, for which a BAA is available. The second is ISO 27001:2022, the credential that covers Information Security Management. The third is ISO/IEC 42001:2023, which addresses AI Management Systems. The fourth is SOC 2, held as both Type I and Type II.

The two ISO credentials are easy to confuse because their names look alike, but they concern different subjects. ISO 27001:2022 is the one about managing information security. ISO/IEC 42001:2023 is the one about management systems for AI. The full designations matter when the credentials are cited: the information security standard is written with 2022, and the AI management standard is written with 2023 and carries the joint ISO/IEC prefix.

A reader who wants more than the names of these credentials goes to Anthropic's Trust Portal. That portal offers further information about the credentials, and it is also where copies of Anthropic's compliance documentation are requested.

All of this is stated for the commercial products, such as Claude for Work and the Anthropic API.